**Q: Lattice plugin for Claude: which tools cover people and org structure?**

Five of the 20 tools listed for the Lattice plugin on the Claude marketplace fall into the people and organization group:

- `whoami`
- `find-employees`
- `find-reports`
- `find-ancestors`
- `list-departments`

Three of these names start with `find-`, one starts with `list-`, and `whoami` is a single word with no hyphen. The marketplace listing gives each tool by name only, with no parameters or descriptions, so it does not spell out what each one accepts or returns. These five appear first in the list, ahead of the tools for reviews, updates, feedback, goals, grow competencies and one-on-ones.